**Skipping cloud authentication behind a gateway**

*Q: Our company gateway handles cloud credentials, so Claude Code shouldn't authenticate on my laptop. Is there one switch for that?*

A: Each provider has its own variable, so pick the one matching where the gateway sends your requests:

- `CLAUDE_CODE_SKIP_ANTHROPIC_AWS_AUTH` skips client-side authentication for Claude Platform on AWS, for gateways that sign requests themselves.
- `CLAUDE_CODE_SKIP_ANTHROPIC_GOOGLE_CLOUD_AUTH` skips Google Cloud authentication for Claude Models on Google Cloud (Anthropic managed), for gateways that attach the credentials themselves.
- `CLAUDE_CODE_SKIP_BEDROCK_AUTH` skips AWS authentication for Amazon Bedrock, for example when you use an LLM gateway.

The two AWS entries are easy to confuse: Claude Platform on AWS uses the first variable, while Amazon Bedrock uses the third.